Scholar Sidekick, a citation plugin in the Claude marketplace, lets an assistant chain three of its tools in one prompt:

```
resolveIdentifier → formatCitation → exportCitation
```

The first step resolves scholarly identifiers into bibliographic metadata, the second formats the citations in a chosen style, and the third exports the references. The plugin's listing calls this end-to-end workflow 'raw IDs → exportable bibliography'. All three tools accept a single identifier or a comma- or newline-separated batch.